**Evaluating the Claude Tag API for Bundle automation. What's covered, and are we even eligible?**

Eligibility comes first: the API is in beta and is available to Claude Enterprise organizations only. For Bundles, which are named sets of access that you attach to Slack channels or workspaces, the endpoints let you list, get, update, attach, and detach.

Three kinds of limits apply. There are rules for attachments, rules for text such as instructions, and certain Bundles that the API can't change at all. Changes also leave a trace, because a Bundle change records events in the Claude Tag Activity Feed. Your Enterprise Admin API key needs `read:claude_tag` for reading and `write:claude_tag` for making changes.